**Being specific when prompting Claude**

Being specific is a prompting technique taught in Claude Academy's course Claude with Google Cloud's Vertex AI, which describes it as one of the most effective ways to improve Claude's results. A specific prompt supplies clear guidelines or steps that direct Claude toward the kind of output the author is looking for. Those decisions are then settled by the prompt instead of being left entirely to the model's interpretation.